Since the oldest messages are about to vanish anyway, the developer of a board-game rules assistant lets users fix typos in them while a summary is being written and the chat carries on.

Those edits need to be blocked. With on-demand compaction on the Claude API (beta `compact-2026-09-04`), nothing that precedes the `compaction` block is transmitted once the block is in place. The turns kept after it are nevertheless checked against the summarized messages as they stood when the compaction request was sent. Altering those messages in the meantime means that new turns build on a history different from the one the check uses.

Treat the messages as frozen from the moment the request with `"compaction": {"type": "summarize"}` goes out. Keep taking turns against the full, unedited history, append only, and drop exactly the summarized range when the block arrives.